Validation errors appear in a museum's exhibit-planning tracker, which links each cloud conversation with Claude to the project it belongs to. The validator accepts only IDs that start with `claude_proj_`, and some now start with something else.

In the Compliance API's remote session list (`GET /v1/compliance/apps/sessions/remote`), `claude_project_id` is the ID of the session's claude.ai project. It has the prefix `claude_proj_`, or `chan_` in the new projects experience, so the validator should accept both.

The field is `null` when the session is not in a project. It can also be `null` for a session that remains after its project in the new projects experience is deleted, so the tracker should not label every `null` as "never in a project". The endpoint is for Claude Enterprise organizations and takes a Compliance Access Key with the `read:compliance_user_data` scope.